An admin may want to know which tools Cowork relies on most, or which ones fail repeatedly. Both questions, along with success rates and average execution times, are answered by analyzing one kind of exported OpenTelemetry record: the tool result event. Exporting these events requires a Team or Enterprise plan and an OTLP endpoint (the URL of an OpenTelemetry collector) configured by an admin. Sessions on a user's own computer also require version 1.1.4173 or later of the Claude desktop app.